Cursor's co-founder Michael Truell called coding a bellwether for what will happen in many other spaces, telling Anthropic that the move from asking questions to taking action is fertile ground for people who want to build companies in other fields. On Cursor's own outlook, he said: "The biggest trend we're excited about is coding agents that can run for hours or days productively and really work with you." Cursor is also excited about companies starting to have internal software factories that are always improving their software on autopilot.